**Atlassian Rovo connector**

The Atlassian Rovo connector is how Claude gets access to Confluence, and it covers both Jira and Confluence. When Claude Cowork is used to write a design doc, this connector lets Claude look up prior RFCs (earlier design proposals) and architecture pages. It also lets Claude write the new document straight into the team's engineering space in Confluence.